Four minutes, or 240 seconds, is the longest that one tool call to an MCP server can run through an MCP tunnel in Claude Enterprise. A tool that needs 300 seconds for a call doesn't fit, while one that finishes in 200 seconds does. The figure comes from the size and timeout limits for connectors, which set the call length for tunneled MCP servers.